`claude plugin eval` is the Claude Code shell command that runs an existing eval suite, a set of test cases with graders, against a plugin and scores the results. Its target argument picks the plugin and the cases. The `--allow-tools` option grants tools the cases need beyond the read-only set, and further options set run count, models, cost, and output. The command needs Claude Code v2.1.269 or later. Every eval run is a real model call on your account, counted against your plan's usage or your API bill.